Running on Docker Compose, a boutique winery's order-support agents are mid-restore: the backup has been renamed into place and the server is still off. The developer remembers replacing the key that signs workers' tokens after that backup was made and wants the retired key kept out of service.

In self-hosted Claude Managed Agents that key is stored in the database, so the restore returned the earlier one. Deleting it makes the server create a new key at startup. The command runs in the old Compose directory, which belongs to the release that the backup came from:

```bash
echo "DELETE FROM store_config WHERE key = 'worker_token_key';" \
  | docker compose exec -T postgres sh -c 'psql -U "$POSTGRES_USER" -d "$POSTGRES_DB"'
```

`$POSTGRES_USER` and `$POSTGRES_DB` are left unchanged, since the container sets them. The step is needed only if the key was replaced since the backup.